Working down a spreadsheet of staff addresses, Kwame, an office manager at a film production company, tries to add an editor to the company's organization on Anthropic's Claude API. The request is refused with HTTP status 400 and the code `already_member`, and he wonders what went wrong.

In the organization Invites resource, `already_member` means that the email address already belongs to a user in the organization. The editor is in the organization, so the invite would be for someone who has joined. The error message names the user, which lets Kwame confirm who holds that address. The error has this shape:

```
error_code: "already_member"
details: AlreadyMemberErrorDetails
  error_code: "already_member"
```

A different code, `invite_already_exists`, covers an address that has a pending invite. The `already_member` code concerns an existing user.